# FAQ: a gateway that normalizes Claude API requests

A gateway, proxy or model router may rewrite JSON before it reaches the Claude API. That matters on models with preserved thinking (Claude Fable 5.2 and 5.1, Claude Mythos 5.2 and 5.1, Opus 5.5+, Sonnet 5.5+, Claude Haiku 5.5). On these models each `thinking` block's `signature` records the `system` prompt, `tools` and messages that preceded it, and a replayed block must still match them.

**Our gateway sorts JSON keys and moves `cache_control` markers. Is earlier reasoning lost?**
No. The check disregards key order and `cache_control` markers.

**It turns string content into a single text block and trims the ends.**
Both are harmless. A string and one text block are treated as equal, whitespace at the start or end of a text block is ignored, and blocks that hold only whitespace are skipped.

**It also collapses double spaces inside text.**
If that makes already-sent text differ between requests, it is an edit. Interior whitespace counts.

**It alphabetizes the tool array and fills in defaults.**
Tools are matched by name as a set, so their position is irrelevant, and a tool field left at its default is not a difference.

**It adjusts other request parameters per call.**
The conversation check ignores parameters outside `system`, `tools` and `messages`. A separate model check decides whether the current model can read a block at all. One turn split into several messages is also tolerated.

**It shrinks images and shortens long tool output in older turns.**
Those are edits. Changed image bytes, tool-result text and `tool_use.input` values all count, as does any difference that is not among the ignored cases. Reasoning after the edit point is dropped (`drop_block`) or the request fails (`error`).